Risk ranking gets sharper when change frequency is known, and the `assess` command of the code-modernization plugin can add a runtime overlay when production telemetry exists. Both inputs are optional. To find out whether they are on hand, the plugin looks for real git history on the legacy code in `legacy/$system` (where `$system` is the system's name) and for a connected APM MCP server or batch logs and runtime exports. These two questions make up Check 5, Optional context, of the modernize-preflight command.